Batch editing with Claude's file creation feature updates Word documents, PDFs, Excel sheets and PowerPoints in one pass while each file keeps its original formatting. The find-and-replace is context-aware. Claude can leave "Acme Inc." formal in legal sections and shorten it to "Acme" elsewhere, change "Customer Success" to "Customer Experience" except in job titles, and convert Euro prices to USD with proper calculations while preserving historical data. File creation is the Claude app's ability to make and edit files directly.